**`budget_tokens` alongside effort on Claude Opus 4.5**

`budget_tokens` is the thinking token budget, and on Claude Opus 4.5 it operates together with the `effort` parameter. Neither replaces the other. Configuration follows two steps: pick the effort level appropriate to the task, and afterwards set `budget_tokens` according to how much reasoning depth that task needs. Claude Opus 4.5 is the only extended-thinking-only model supporting effort, and it is deprecated on Anthropic-operated platforms.